A payments startup's reconciliation agents reach the company's model proxy with tokens that live for 60 seconds. The server refuses every freshly issued token, and the developer suspects the identity service.

The cause is a default on the self-hosted Claude Managed Agents server. With `inference.provider: gateway` and `inference.credentials.supplier: oauth_exchange` (short-lived tokens), `inference.credentials.renew_before` controls how early a token is replaced. The server stops using a cached token that long before it expires and gets another for the next model call. It also refuses any token valid for less than this value. The default is `90s`, which a 60-second token never meets.

Keep the value below the tokens' lifetime:

```yaml
inference:
  provider: gateway
  credentials:
    supplier: oauth_exchange
    renew_before: 20s
```

The environment variable for this setting is `CMA_INFERENCE__CREDENTIALS__RENEW_BEFORE`.